**Q: We already run LiteLLM for all our internal AI traffic. Can Claude Desktop go through it, or does it have to talk to a model provider directly?**

It can go through LiteLLM. Claude Desktop on third-party (3P) accepts an LLM gateway that you host as its inference provider, and LiteLLM, Portkey, and in-house proxies are all examples of such a gateway. Once it's configured, sessions in the Claude tab and the Code tab send their model requests to your gateway. The gateway forwards each request to the provider that serves the Claude models, and the responses come back through the gateway. The one prerequisite is that your gateway implements the Anthropic Messages API.